Notes telling Claude how to handle a message, or what changed in the session, can be visible in Compliance API transcripts of Claude Tag and the new projects experience, placed between `<system-note>` tags within a `text` block. Session-wide instructions and context, a project's instructions and memory among them, use a different XML-style wrapper. That wrapper typically starts the first `user` message, may make up all of it, and carries the same `nonce` attribute on its closing tag: `<session-context nonce="...">`. Only some Anthropic-added text is tagged like this, and the endpoints are limited to Claude Enterprise organizations.